**Q: My understanding is that coding or unlinking data doesn't end the identifiability question, and that the FDA template in Anthropic's clinical-trial-protocol skill wants it discussed further. Correct?**

A: Correct. Section 10.1.3, Confidentiality and Privacy, of FDA-Clinical-Protocol-Template.md in the anthropics/healthcare repository suggests two steps. First, describe whether identifiers will be attached to data or samples, or whether the data will be coded or unlinked. Second, if the data are unlinked or coded and additional information is available, discuss whether that information might make specific individuals or families identifiable. The template's examples of such information are age, ethnicity, sex and diagnosis. Both points appear among the items that the template tells authors to consider including.